**A different `max_tokens` for the retry**

Sometimes the `max_tokens` value chosen for the requested model isn't the one a developer wants when another model takes over a refused request. On the Claude Messages API, a setting like this can be changed for an individual attempt. The place to do so is that model's entry in the `fallbacks` list, the parameter with which server-side fallback, a beta feature, is given the models to run in order after a refusal.